**Too much over time, or too much in one chat?**

Two separate things can constrain your work with Claude. If you have used up what your plan allows for a period of time and have to wait for a reset, you have reached a usage limit. If instead a single conversation holds more information than Claude can work with at once, the constraint is the context window, and this is called a length limit. Telling the two apart helps you use Claude more effectively, since each works by its own rules.